**Generate Diagnostic Report** is the menu item in Claude Desktop on third-party (3P) that produces a `.zip` file for investigating installation or setup problems. Run it on the affected machine: open **Help → Troubleshooting → Generate Diagnostic Report**, click **Export to file**, and choose where to save the `.zip` file. If Claude's window is empty, selecting that same menu item opens the save dialog directly.